Kwame's nightly inventory job reports exactly 20 service accounts in a Claude workspace where his data team knows there are about sixty. Nothing failed; the number simply stopped at a round figure.

That figure is the default page size of the Claude API's List Service Account Workspace Members endpoint. Its optional `limit` query parameter sets the number of results per page, with a default of 20, a minimum of 1 and a maximum of 100. Setting it to 100 would fit Kwame's sixty accounts into one response:

```bash
curl "https://api.anthropic.com/v1/organizations/workspaces/$WORKSPACE_ID/service_accounts?limit=100" \
    -H "Authorization: Bearer $ANTHROPIC_API_KEY"
```

The variable must hold an OAuth access token with the `org:admin` scope, since Admin API keys are not accepted here. Should the workspace ever exceed 100 members, `limit` cannot go higher, and Kwame would follow the `next_page` cursor for the rest.